An unbilled request can still use up rate limit capacity on the Claude API. This is the case for classifier refusals, the HTTP 200 responses in which `stop_reason` is `refusal` because a safety check declined the request. When estimating how close an application is to its rate limits, include every refused request, regardless of whether it produced a charge.